**Q: We bill internal teams for agent runs built on the Claude Agent SDK for TypeScript. Each result has a cost figure per model, but how do I know which price list it should be matched against?**

Look at the `modelUsage` entries in the result message. Version 0.3.218 of the TypeScript SDK added two fields to every entry, `canonicalModel` and `provider`, so that a downstream billing system can pick the correct rate table for that entry's `costUSD` value. Key your rate lookup on those two fields. `modelUsage` is also the right place to do cost accounting in general: the 0.3.223 notes described it as cumulative and covering all query-pipeline calls, whereas `usage` is per-turn and covers the main loop only.